# Troubleshooting: attaching a KMS key to a Workspace on Claude Platform on AWS

**Symptom:** On Claude Platform on AWS, a request that sets a Workspace's `external_key_id` returns an error. That field attaches a customer-managed encryption key (CMEK), which encrypts the data stored for the Workspace. This platform validates the key against the Workspace at the moment of attachment, so a key-policy problem shows up as an error on that same request.

**Is CMEK enabled?** The field can be set only when CMEK is enabled for your organization.

**Is the value an ARN?** For an AWS KMS key on this platform, `external_key_id` holds the key's ARN.

**Is the key in the right Region?** Your organization's own key must be a single-Region key located in the same Region as the Workspace.

**Is the key in another AWS account?** A key outside the Workspace's AWS account can be attached only by updating an active Workspace. Create the Workspace with `POST /v1/organizations/workspaces` and no key, then attach the key in an update.

**Does the key policy know the compartment?** Each Workspace object carries a `compartment_id` that identifies its encryption compartment. For an AWS KMS key that isn't bound to a user profile, the key-policy condition references this value to scope the key to the compartment. Claude Platform on AWS has no separate validation value and checks the key against the Workspace's own `compartment_id`. If your policy uses the compartment condition, add the value first and attach the key afterward.

Confirm the ARN before retrying, because a successfully attached key cannot be detached or replaced.